**Q: What can wipe `/workspace` files when sandboxes start after a self-hosted Claude Managed Agents database restore? I want to cover every case.**

There are two risks, each with its own fix, and both fixes come before sandboxes start.

First, sessions that you just archived again and sessions newer than the backup lose their `/workspace` files after sandboxes start. Copy those files out beforehand.

Second, idle sessions can lose `/workspace` at the start because of the workspace retention setting. Note your usual value, then set it to `0` in the files of the release that you're starting: `CMA_SANDBOX_WORKSPACE_KEEP` in `.env`, or `dispatcher.retentionDays` in each sandbox values file. Add the setting even where the line is missing. In `.env` it looks like this:

```
CMA_SANDBOX_WORKSPACE_KEEP=0
```